JetBrains sees autonomous coding agents as a new AI tool that complements the traditional IDE and can increase end-to-end developer productivity. Junie product leader Andrew Zakonov said in Anthropic's case study: "We believe coding agents will open two doors. First, they multiply development speed and improve code quality. Second, they make coding more pleasant and fun by helping developers find better creative solutions."